In the Claude API, "user profile" names the way Anthropic separates the requests of one end customer from the developer's own requests and from those of other end customers. An end customer is anyone, a person or a company, who uses Claude through the developer's product or platform. The separation matters because that customer's traffic reaches Anthropic under the developer's organization, mixed with everyone else's.